**I have older code built on the single `computer` tool. Which versions work that way, and will any Claude model accept them?**

The earlier dated versions of Anthropic's computer use tool, API types `computer_20241022` through `computer_20251124`, keep the single `computer` tool with an `action` parameter, along with their respective beta headers. In the sidebar of the Anthropic Computer Use Demo (anthropics/claude-quickstarts) they appear as the `computer_use_*` entries.

Support depends on the model. The demo's README says a model supports either the `computer_toolset_20260801` toolset, where each action is its own member tool, or the earlier dated versions it was trained with. Each model's supported versions are listed in the computer use documentation at https://docs.claude.com/en/docs/agents-and-tools/computer-use.